`latest_version_id` replaces `latest_version` on Skill objects once Claude API requests to the Skills API stop sending the `skills-2025-10-02` beta header. It holds a version ID such as `"skver_01AbCdEfGhIjKlMnOpQrStUv"`. Two more reads change with it. The Skill's label comes from `display_name` where it came from `display_title`. And `source` is now an object, for example `{"type": "custom"}`, so code checks `source.type` and no longer compares `source` with a string.